A launch checklist for an app in which Claude clicks and types on a desktop should include a user-facing item. End users need to hear about the relevant risks, prompt injection from on-screen content being one, and they need to give consent. Both come before the capability is switched on, not after. This order of informing, getting consent and then enabling applies to the computer use tool on Claude Platform.